`block.AsAny()` in the Anthropic Go SDK returns the actual variant behind a response content block. Each block in `resp.Content` is a `ContentBlockUnion`, a flattened struct, so a type switch on `AsAny()` identifies variants such as `anthropic.ToolUseBlock`. Once the variant is a tool-use block, `JSON.Input.Raw()` gives the tool input as a raw JSON string, ready for `json.Unmarshal`.

```go
switch v := block.AsAny().(type) {
case anthropic.ToolUseBlock:
    fmt.Println(v.JSON.Input.Raw())
}
```